**How does a limited-network environment in Anthropic's Terraform provider reach PyPI or npm?**

Set `allow_package_managers` to `true`. In the `anthropic_beta_environment` resource of the Anthropic Terraform provider, the boolean `config.cloud.networking.limited.allow_package_managers` permits outbound access to public package registries (PyPI, npm, etc.) beyond the domains listed in `allowed_hosts`.

```terraform
networking = {
  limited = {
    allow_package_managers = true
  }
}
```

Three rules govern the setting. It defaults to `false` on creation. It must be `true` when `packages`, the package manager configuration under `config.cloud`, are specified. And removing it from the configuration keeps the current value, so a setting of `true` stays `true` after you delete the line.